**Q: Which actions does the quickstarts browser tool have that computer use lacks?**

There are seven. The custom browser tool in the browser-use-demo, part of Anthropic's claude-quickstarts repository, includes these web-specific actions that are not available in computer use:

- `navigate` goes to a URL or moves through history.
- `read_page` gets the DOM tree with element refs.
- `get_page_text` extracts all text content.
- `find` searches for text and highlights matches.
- `form_input` sets a form element's value directly.
- `scroll_to` scrolls an element into view.
- `execute_js` runs JavaScript in the page context.

Computer use provides general desktop control for any application, while the browser demo concentrates on browser-based tasks. Its mouse, keyboard, screenshot, scroll, zoom and wait actions are shared with computer use.